**New to Managed Agents here. My sessions will get long. What do I have to configure so the history doesn't overflow the context window?**

Nothing needs configuring for that. Compaction, which means summarizing older conversation content so the active context stays manageable, is always on in Managed Agents. It compacts the session's conversation history so that it fits the context window, and you don't opt in. You may have seen examples that add a `compact_20260112` edit to `context_management.edits`. Those belong to the Messages API, where threshold compaction is a beta feature that each request has to enable. A Managed Agents session gets compaction without that step.